A user asking about a document at the command line needs some way to tell the application which server-side content to fetch. In the CLI application from the Claude Academy course "Introduction to Model Context Protocol", a message such as "What's in the @..." does that job. The application's own code detects it as a request for a Model Context Protocol (MCP) resource and asks the MCP server for the content by sending a ReadResourceRequest.